In a bike-repair booking product, the worker that handles cancelled subscriptions already holds the token it uses to call the Claude API. Nobody wants to ship a second credential to that worker just so it can stop charging a shop.

For Linked billing customers, the Claude API unlink endpoint suits this worker. `POST /v1/user_profiles/{id}/unlink` on `api.anthropic.com` authenticates with the access token of your app's operator service account, obtained through Workload Identity Federation from a rule with the default `workspace:developer` scope. The other route, a revocation request to `auth.claude.com`, needs the app's client authentication.

The unlink endpoint requires the beta header `user-profiles-search-2026-08-30`; the revocation request takes none. It also ends every connection of your app on the profile. Claude Platform OAuth is a Beta Service that can change and might not be suitable for production.